**What happens in `research-start` if none of the clinic's uploaded files fit my topic?**

The skill, which belongs to the legal-clinic plugin in Anthropic's anthropics/claude-for-legal repository, has Claude look through the clinic's seed documents before building a research roadmap. Those are the materials the supervising attorney uploaded, such as filing guides, local court rules and prior memos. When none of them match the issue, the skill tells Claude to say so plainly, with this wording: "No clinic seed documents match this issue — proceeding straight to primary sources". It also gives an explicit instruction not to fabricate a match.